At a community radio station, a request line uses Claude to queue songs. The developer prefers to dispatch the `queue_track` call personally, so the code scans each reply and fires the function as soon as it finds a tool call in the content.

Finding a call in the content isn't enough. On models later than Claude 5.5, a response that doesn't match its schema can end with the stop reason `schema_enforcement_failed`, and that turn may still contain tool calls. The Claude SDK tool runner (beta) skips them, apart from a few exceptions such as SDK versions released before August 26, 2026. Code that executes calls itself has to make its own check: confirm first that the stop reason is `tool_use`. In Python:

```python
for message in runner:
    if message.stop_reason != "tool_use":
        continue
    # run the call in your own code here
```